Caylent Accelerate, the agentic delivery system built by the AWS consultancy Caylent, runs each customer workflow as a pipeline of stages assigned to specialized Claude agents. There is an inventory parser, a dialect translator, a guardrail validator and a summary generator, and each is scoped to only the tools it needs. An orchestrator routes work between them and selects the model for each task: Haiku for high-volume parsing, Sonnet for synthesis and executive output.